A retail chain's sync job downloads a Claude transcript again only when the session's `updated_at` moves forward. For one product, stored copies keep ending earlier than the real conversations.

The affected sessions have `product_surface` set to `claude_duet`. The Compliance API's remote session endpoints return these Claude Duet sessions to Claude Enterprise organizations, in beta, and such a session can gain messages while `updated_at` stays the same. The timestamp can't serve as the change signal, so the job should refetch these transcripts periodically, with the session's ID in `SESSION_ID`:

```bash
curl --fail-with-body -sS \
  "https://api.anthropic.com/v1/compliance/apps/sessions/remote/$SESSION_ID/messages" \
  -H "x-api-key: $ANTHROPIC_COMPLIANCE_ACCESS_KEY" \
  -H "anthropic-version: 2026-10-21"
```

The Compliance Access Key needs the `read:compliance_user_data` scope.